When a plugin's README lacks an install line, Claude Code 2.1.295 and its validator print the line to paste. The advice leaves the exit code as it was, with or without `--strict`, and it comes from `claude plugin validate`. A separate problem, a settings file that does not load, draws a warning in that version from the commands that write to the file: `claude plugin install`, `enable`, `disable` and `marketplace add`.